**Dropped the `compaction` parameter as the error suggested, tried threshold compaction, and that's rejected too. Am I stuck?**

Not stuck, but check `messages` for a `compaction` block that compaction on demand returned. With that block present, the Messages API rejects compaction at a token threshold, while the running or late results of your async calls rule out the `compaction` parameter.

The way out is to turn the async calls into ordinary ones. End each running call, replace each async call's first result with one final result holding the output that Claude should keep, and remove the late results along with any `user` message left empty. The `compaction` parameter then works again. These edits invalidate the prompt cache from the first edited message and can fail the prefix check if responses have thinking blocks.